When a program will process the output of an MCP tool, it should receive structured, machine-readable data with consistent field names and types and with every available field and piece of metadata included. That is the job of the JSON format, requested with `response_format="json"`. Anthropic's MCP server best practices reference, part of the mcp-builder skill in the anthropics/skills GitHub repository, says that all data-returning tools should support it along with a Markdown format.